Public code-hosting sites carry two risks for an agent's sandbox: strangers can put content on them, and code in the sandbox can send files up to them. In Claude Managed Agents (beta), one switch on a `limited` environment exposes `github.com`, `gitlab.com`, and `bitbucket.org` in full, because they are among the package manager hosts. The recommendation is `false`, with an exception for environments whose `packages` setting names packages. The switch is `allow_package_managers` (`allowPackageManagers` for Java and PHP, `AllowPackageManagers` for C# and Go).